When two blocks share a name, Helm retains the last one and reports nothing. For self-hosted Claude Managed Agents on Kubernetes, appending a fresh top-level block for SMTP settings would therefore discard one of the two without warning. To avoid that, edit the block already present: the email settings (`mail`, plus `console.url` for links in the alerts) belong under `config` inside the existing `server` block.